# How to lay out an Agent Skill folder

An Agent Skill is a folder that teaches an AI agent how to perform a specific task. These steps cover what goes into the folder.

**1. Create the folder and its `SKILL.md`.** Make a directory such as `my-skill/` and put a file named `SKILL.md` inside it. No other file is required, so a folder holding only `SKILL.md` has every file that the format demands.

**2. Fill in the metadata.** `SKILL.md` must carry at least two pieces of metadata, `name` and `description`.

**3. Write the instructions.** The same file holds the instructions that tell the agent how to carry out the task.

**4. Add optional directories where the task needs them.** A full layout contains these paths:

```
my-skill/SKILL.md
my-skill/scripts/
my-skill/references/
my-skill/assets/
```

Each optional directory has its own purpose:

- `scripts/` holds executable code.
- `references/` holds documentation.
- `assets/` holds templates and resources.

The folder is not limited to these three. Any additional files or directories may sit alongside them.

**5. Know when the extras are used.** Bundled material comes into play during execution, the stage in which the agent follows the skill's instructions. At that point the agent may run bundled code or load referenced files as the work requires. Both actions are optional and happen as needed, so a document in `references/` is not necessarily read each time the skill is used, and a program in `scripts/` is not necessarily run.